**Doing work once a tool has finished in Claude Code**

Some mod logic belongs after a tool completes, such as a log line saying that the tool is done, and it should leave the output Claude reads untouched. A hook (a mod's event handler) on `tool.call` does this in three steps. It lets the tool run and holds on to the result, does its own work, and returns the stored value unchanged. The first step is written `await next(e)`, where `next` is the next handler and `e` is the event. The JavaScript is:

```javascript
on('tool.call', async ($, e, next) => {
  const result = await next(e)
  $.ui.log(e.tool + ' finished')
  return result
})
```